The `/resume` picker in Claude Code was changed in version 2.1.69 (March 5, 2026) to show a session's most recent prompt instead of its first one. This also resolved some titles appearing as `(session)`. That release included a model change as well: Sonnet 4.5 users on the Pro, Max and Team Premium plans were automatically migrated to Sonnet 4.6.